**Q: How debuggable is an event-driven multi-agent system compared with one run by an orchestrator?**

A: It is harder to debug. Anthropic lists tracing as a weakness of the message bus pattern, in which agents publish and subscribe to events through a router, in its April 10, 2026 post "Multi-agent coordination patterns." The flexibility of event-driven communication is what makes tracing harder. When one alert triggers a cascade of events across five agents, as in the post's illustration, understanding what happened requires careful logging and correlation. An orchestrator, the lead agent that plans and delegates work, makes sequential decisions, and the post says following those is easier than debugging a message bus.